**The "expected result" line in a runbook**

A ferry operator's timetable assistant runs in EKS pods, and its maintainer is writing a runbook for night-shift colleagues. One step has them post the pod's token to `https://api.anthropic.com/v1/oauth/token`. The line describing a healthy answer is still blank.

That step is a manual test of Workload Identity Federation (WIF), which swaps the pod's Kubernetes-projected token for Claude API credentials. Two fields in the response mark success:

- `access_token`, whose value begins with `sk-ant-oat01-`
- `expires_in`, a number counted in seconds

The runbook can tell readers to look for the prefix and to read `expires_in` as seconds. It can also describe the unhealthy case: a `401` `authentication_error` with the message `Authentication failed`, whose deny reason is shown on the authentication history page in the Claude Console.